`resource_arn` on a Managed Agents memory store in the Claude API beta on Amazon Bedrock holds the ARN (Amazon Resource Name) of the memory store itself. It isn't the ARN of an IAM role. The value is at most 512 characters long and never changes. A store that was created without an ARN has null in this field.

```json
{
  "resource_arn": null
}
```